**Q: Our plugins live in `platform/claude-plugins` on our company's own GitHub server. Can I just give Claude Code `platform/claude-plugins` when I add the marketplace?**

No. In Claude Code's `/plugin marketplace add` command, the `owner/repo` shorthand always resolves to github.com, so it would point to the wrong host. A plugin marketplace (a repository that distributes plugins) hosted on GitHub Enterprise Server, the self-hosted edition of GitHub also called GHES, has to be added with its full git URL. HTTPS URLs are recommended:

```bash
/plugin marketplace add https://github.example.com/platform/claude-plugins.git
```

Replace `github.example.com` and the repository path with your own. In the CLI and desktop app, Claude Code clones the marketplace with the machine's existing git credentials, so you need git access to the GHES host from that machine. GHES support is available for Team and Enterprise plans.